**Helping a new Claude model pick up your style right away**

After an older Claude model is deprecated, a user may want its successor to adjust immediately to how they like to communicate and what they prefer. Anthropic points to two settings that can help a new model learn this: turning on memory, and permitting Claude to search past chats. Like other transition strategies, these can only go so far toward replicating the experience of a particular earlier model.